A freelance mobile contractor has been hired to add video sessions to a fitness studio's Android app. He wants two bookmarks before he writes code: one page that explains setup, and one that indexes the API.

The Zoom plugin for Claude, a partner-built plugin in Anthropic's knowledge-work-plugins GitHub repository, supplies both. Its Video SDK Android reference map lists two documentation anchors, meaning the links that serve as entry points to Zoom's documentation:

- Getting started and integration: https://developers.zoom.us/docs/video-sdk/android/
- API surface index: https://marketplacefront.zoom.us/sdk/custom/android/index.html

The two links cover different needs and sit on different hosts. While wiring the Zoom Video SDK into the studio's app, he uses the developers.zoom.us page. When he needs to see what the Android API offers, he opens the index on marketplacefront.zoom.us.